The operations dashboard of a warehouse-scheduling product shows a "sent at" time for each notification from Claude Managed Agents. The developer fills that column from `created_at` in the request body and notices that a retried notification shows the same time as the first attempt.

Managed Agents webhooks carry two clocks. The envelope field `created_at`, a timestamp such as `2026-03-18T14:05:22Z`, records when the event occurred, for example when a session went idle. It does not record when Anthropic attempted the delivery. The clock for the delivery attempt is the `webhook-timestamp` header, which arrives on every delivery along with `webhook-id` and `webhook-signature`.

The dashboard therefore needs two columns. "Happened at" comes from `created_at` in the JSON body, and "sent at" comes from the `webhook-timestamp` header of the particular request being logged.